**Do I really need to guard my async tool against being called twice? I assumed Claude would always pick up the result I send.**

It's worth guarding when a second run would cost money or change something. With async tools on the Claude API, you answer a slow call with `"status": "running"` and send its output later as a late result. In rare cases, Claude calls the same tool again and doesn't use that late result.

Make the repeat call safe in your tool code. Suppose that the tool starts a paid video render. On a repeat call, return the job that's already running, or return its stored result if it has finished, and don't start the render again.